Projected EBIT in a DCF model equals revenue minus COGS minus operating expenses, so each cost line needs its own assumption. Three of them are set as percentages of revenue: COGS; SG&A, which is often semi-fixed and so carries scale effects; and R&D, which is critical for tech and pharma companies. Depreciation and amortization is based on capital expenditure assumptions instead. These rules come from step 3 of the DCF process in `valuation-methodologies.md`, a reference of Anthropic's initiating-coverage skill for equity research.